A real estate portal sends listing photos to Claude along with a long shared style guide and a tool definition for recording room features. The team wants to move this work to cheaper background processing, but assumes that only plain text prompts qualify and has begun stripping out the images.

The stripping is unnecessary. The Message Batches API processes Messages API requests asynchronously at 50% of standard prices, and most Messages API features work inside a batch request, including vision, tools and caching. The photos, the tool and the cached style guide can all stay.

In the Java SDK, each request is built with `BatchCreateParams.Request.Params.builder()`, which has the same methods as the regular message builder, such as `.addTool()`. A few things are excluded: a batch request can't set `stream`, `speed`, `fallbacks` or `max_tokens: 0`, and it can't use async tools.